**`stop_details` is always present under Resumable Messages**

`stop_details` is part of every response once a request enables Resumable Messages, a Claude Platform beta. When it holds no resumption token of type `available`, the client turns to `stop_reason`. A value such as `end_turn` says that the turn ends. With `max_tokens`, `server_timeout` or `pause_turn`, the missing token means that `stop_details.resumption` has some other type, for example `unavailable`.